**Why do language models like Claude mix long and short tokens? Wouldn't one size be simpler?**

Each size solves a different problem. Tokens are the smallest units a language model works with, ranging from whole words down to characters or bytes. Larger tokens make better use of data during both inference and pretraining, so they are used whenever possible. Smaller tokens let the model cope with words that are uncommon or that it has never seen before. The tokenization method, meaning the way text gets encoded into tokens, is a consequential choice: it can affect the model's performance, the size of its vocabulary, and how well it handles out-of-vocabulary words.